To deal with missing app context in a Zoom Contact Center PWA (progressive web app), the recommended approach is to call `getAppContext()` and pair it with a token decryption flow on the backend. The advice appears in the Contact Center web troubleshooting guide of the partner-built Zoom plugin in Anthropic's knowledge-work-plugins repository. According to that guide, the underlying problem is that the PWA path is inconsistent about supplying one header, the app context header named `x-zoom-app-context`.